**How many approaches are there for building on Claude Platform?**

*A colleague says everything goes through one API where I do all the agent plumbing myself. True?*

That's only half of it. Claude Platform has two ways to build. The first is the Messages API, where you run your own agent loop. The second is Claude Managed Agents, which runs the loop, the tools, and the sandbox for you. Your colleague is describing the Messages API route, but it isn't mandatory. Both options belong to Claude Platform, which gives you programmatic access to the same Claude models used in claude.ai and Claude Code. The choice between them comes down to who operates the machinery around the model: your code, or Claude Managed Agents.